**Reviewing a Java PR: is `if (request.body() != null)` still the right test after moving to SDK v3?**

No. In v3 of the Anthropic Java SDK, the release for Claude API version `2026-10-21`, `HttpRequest.body()` returns an `Optional`. In v2 it returned the value itself, or `null` when there was none. Ask for `isPresent()` instead of the null comparison.

Three other getters follow the same pattern and deserve a look in the same review: `filename()` and `mimeType()` on `McpResourceFile`, and `detail()` on `CredentialSource`. With `file` as an `McpResourceFile`, the rewrite looks like this:

```java
// v2
String filename = file.filename();
if (filename != null) {}

// v3
Optional<String> filename = file.filename();
if (filename.isPresent()) {}
```